**Questions and Answers: `RawMessageStreamEvent` in the Claude API C# SDK**

*Where do these events come from?*
Calling `client.Messages.CreateStreaming(parameters)` with a `MessageCreateParams` value begins a streaming request. The items it yields are of type `RawMessageStreamEvent`, and C# code consumes them with `await foreach`.

*How does code tell one kind of event from another?*
Through the type's TryPick methods, each of which tests for one kind of event. There are six:

- `TryPickStart`
- `TryPickDelta`
- `TryPickStop`
- `TryPickContentBlockStart`
- `TryPickContentBlockDelta`
- `TryPickContentBlockStop`

*Why is `TryPickMessageStop` missing from that list?*
No such method exists. The naming leaves off the `Message`/`Raw` prefix, so the method to call is `TryPickStop`.

*Which method gives the text to display?*
Text takes two checks in a row. `TryPickContentBlockDelta` selects an incremental update to a content block, and `TryPickText` on that update's `Delta` selects the text:

```csharp
var aggregator = new MessageContentAggregator();
await foreach (RawMessageStreamEvent streamEvent in client.Messages.CreateStreaming(parameters).CollectAsync(aggregator))
{
    if (streamEvent.TryPickContentBlockDelta(out var delta) &&
        delta.Delta.TryPickText(out var text))
    {
        Console.Write(text.Text);
    }
}
Message message = aggregator.Message();
```

Events that fail either check print nothing, and the loop moves on.

*Should those text pieces be concatenated to form the final reply?*
They should not. The SDK puts together the final `Message` on its own, with content, tool inputs, stop reason and usage. In the code above, `CollectAsync(aggregator)` collects events during the loop, and `aggregator.Message()` returns the finished object once the loop ends. The deltas serve only the live display.